"Why is it ignoring our project instructions?" asks Dana, a QA lead, after posting `@Claude write a test plan for the checkout flow` in her team's Slack channel. The answer was generic, even though the repository holds detailed guidance.

In Claude Tag, Anthropic's Slack app, every session begins in a fresh sandbox with no repository checked out. A repository's Claude Code configuration takes effect only after Claude clones that repository. The clone happens when two conditions hold: the Slack message names the repository, and an admin has granted that repository to the channel. Dana's message named none, so Claude worked without one. She should mention it directly:

```text
@Claude write a test plan for the checkout flow in the storefront repository
```

If an admin hasn't granted `storefront` to the channel, she needs that grant first.